Diego is adding a help box to a gardening app whose server is written in Go. He has the visitor's question as a plain string and tries to drop it straight into the request to Claude, but the field expects a different type than a string.

With the Anthropic SDK for Go, a request to the Claude API is described by the struct `anthropic.MessageNewParams`. Its `Messages` field is a slice of `anthropic.MessageParam`, so even a single question goes inside a slice. Building a user's text message takes two nested calls: `anthropic.NewTextBlock("...")` holds the text, and `anthropic.NewUserMessage(...)` wraps that block as a message from the user.

```go
anthropic.MessageNewParams{
	MaxTokens: 1024,
	Messages: []anthropic.MessageParam{
		anthropic.NewUserMessage(anthropic.NewTextBlock("When should I prune roses?")),
	},
	Model: anthropic.ModelClaudeOpus5_6,
}
```

Diego passes this struct as the second argument of `client.Messages.New`, after the context.